# Pre-release checklist for a Messages API feature that relies on threshold compaction

Threshold compaction makes the API summarize older context when a request's input tokens reach a threshold called the trigger. The items below apply to a Claude API integration written with the Python SDK.

1. **Confirm the opt-in.** The Messages API compacts only on request. Two pieces are needed: the `compact-2026-01-12` beta header and a `compact_20260112` entry in `context_management.edits`.

```python
import anthropic

client = anthropic.Anthropic()
response = client.beta.messages.create(
    betas=["compact-2026-01-12"],
    model="claude-opus-5-6",
    max_tokens=16000,
    messages=[{"role": "user", "content": "Plan a data pipeline with me"}],
    context_management={
        "edits": [
            {
                "type": "compact_20260112",
                "trigger": {"type": "input_tokens", "value": 80000},
            }
        ]
    },
)
```

2. **Verify the trigger value.** The 80,000 above clears the minimum of 50,000. Removing `trigger` restores the default of 150,000 input tokens.

3. **Record the release stage.** The feature is in beta, and only select models support it. Claude Opus 5.6, used above, is supported on the Claude API.

4. **Record the data handling terms.** Zero data retention eligibility applies, with restrictions for Covered Models, and compaction results are returned and round-tripped statelessly through the API response. HIPAA eligibility does not apply.

5. **Account for the summarizer.** The request above has its summary produced by Claude Opus 5.6, the model it names. Substituting a cheaper model for that step is not possible.

6. **Keep Managed Agents separate.** The opt-in in item 1 belongs to the Messages API. Managed Agents compacts session history to fit the context window at all times and reports each compaction with an `agent.thread_context_compacted` event.